The circuit breaker for Inference hooks (Claude Enterprise) trips on sustained webhook failures that can be attributed to your AI security server, the endpoint that returns allow or deny verdicts. Tripping stops enforcement. A single breaker serves all check types, so failed prompt checks, failed tool call checks and failed file checks (beta) feed the same count. When the server replies with HTTP `413`, that reply is treated as a failure. In **Shadow mode**, where a deny blocks nothing, no error counts toward the breaker.